Months ago, an identity engineer at a retailer hand-set forty analysts to tailored permissions in Claude. Last week she connected role assignment to the company's identity provider. Now the analysts report that their access has changed, though nobody edited their accounts.

This is how Claude Enterprise behaves with SCIM directory sync and group mappings enabled: each member's role is owned by the sync. A member whose role was set to "Custom" before group mappings were enabled reverts to their mapped role on the next full sync. The exception is a member who is in an identity provider (IdP) group mapped to "Custom." Since custom roles only apply to members whose role is "Custom," the revert removed their tailored access. To keep it, she puts the analysts in an IdP group mapped to "Custom."